Every time a translation job moves to a new stage, Yuki's script wants to relabel the agent conversation behind it: drafting, then reviewing, then delivered. She has written guard code that checks whether a label already exists, because she worries that labelling twice will break something.

In the TypeScript Agent SDK the guard is unnecessary. `renameSession()` changes a session's title, `tagSession()` sets its tag, and repeated calls to either are safe. The most recent title wins, and the most recent tag wins.

```typescript
import { renameSession, tagSession } from "@anthropic-ai/claude-agent-sdk";

async function relabel(sessionId: string) {
  await tagSession(sessionId, "drafting");
  await tagSession(sessionId, "reviewing"); // this tag wins

  await renameSession(sessionId, "Catalogue, first pass");
  await renameSession(sessionId, "Catalogue, final"); // this title wins
}
```

Each title still has to be non-empty after trimming whitespace, and passing `null` to `tagSession()` clears the tag.